# Code review: clearing the description on a GitHub Actions federation rule

The change under review edits a Claude API federation rule, the workload identity federation object that mints OAuth tokens for an external OIDC identity. The rule's issuer is GitHub Actions, and its stored `match` does not constrain tenant identity. The script posts this body to the beta endpoint `POST /v1/organizations/federation_rules/{federation_rule_id}`:

```json
{"description": null}
```

**The `null` is correct.** It clears the description, which ends up stored as an empty string. Omitting the field would leave the text unchanged, and a string of at most 2000 characters would replace it.

**The body is incomplete for this rule.** GitHub Actions is a well-known shared issuer, along with GitLab, Buildkite, Terraform Cloud and Google. Rules on these issuers must constrain tenant identity through an identity-bearing claim, a tenant-pinning subject prefix such as `repo:YOUR_ORG/...`, or a CEL condition that references one of those identity claims. The check runs on each update. Because the stored match falls short, even this description edit has to carry a conforming `match`:

```json
{
  "description": null,
  "match": {
    "condition": "claims.repository_owner == \"YOUR_ORG\""
  }
}
```

**Preserve the existing matchers.** Setting `match` replaces the entire object. If the stored version has an `audience` that should still apply, copy it into the new object next to `condition`. All populated matcher fields must pass.

**One suggested workaround does not work.** A comment proposed pointing the rule at another issuer, but `issuer_id` is immutable. Should the script later set `target`, that object is also replaced whole, and it is currently always of type `service_account`.